A market analyst has let several research agents loose on a topic and now has a folder full of notes she has no time to read one by one. She wants a single command that turns them into something her director can skim. In the research-agent demo in Anthropic's GitHub repository anthropics/claude-agent-sdk-demos, that command is `/summarize`. It is a slash command defined in the file `research-agent/.claude/commands/summarize.md`, whose frontmatter reads:

```markdown
---
description: Summarize all current research findings
---
```

The body opens with the instruction: "Read all research notes in files/research_notes/ and create an executive summary." That folder is where the demo's Researcher subagents save their findings after searching the web, so `/summarize` works from everything they have gathered so far.